`anthropic_beta_organization_webhook` is a resource in the Anthropic Terraform provider, whose source address is `anthropics/anthropic`. The resource represents a webhook endpoint, meaning an HTTPS URL that receives a signed request for each event it subscribes to. Its owner is the Anthropic organization as a whole, not any one of the organization's workspaces. The provider that contains it is in public beta.